**The `model` key in a classifier's `def.yml`**

`model` is a required key that selects the Claude model answering a custom Claude Approvals classifier's question. It accepts either a model family in lower case, such as `opus` or `sonnet`, or the exact Claude API ID of a generally available model.

```yaml
model: opus
```

Whichever form you use, the model has to support auto mode. Your organization's list of allowed models also applies to classifier runs. Claude Approvals is in public beta for organizations on Team and Enterprise plans.